A founder is about to sign an AI vendor contract that no lawyer has seen. He has booked a short call with one and doesn't know what to bring.

The `/vendor-ai-review` skill, in the `ai-governance-legal` plugin of Anthropic's `anthropics/claude-for-legal` repository, covers this case. When the user's role is Non-lawyer and no attorney has reviewed the agreement, the skill has Claude generate a 1-page summary to bring to the attorney. The brief covers:

- the vendor and the use case
- the key terms reviewed: data use, liability, auditability, model change and human review
- where vendor positions diverge from policy
- what is being accepted
- what could go wrong
- what to ask the attorney

The brief is offered because signing has legal consequences. Claude does not move on to recommending signature until the user gives an explicit yes that an attorney has reviewed the agreement.